The Zoom plugin is a Claude plugin for planning, building and debugging Zoom integrations. It sits in the `partner-built/zoom-plugin` directory of Anthropic's `knowledge-work-plugins` repository on GitHub. Among its skills is `video-sdk`, which includes a file titled "Common Issues" at `skills/video-sdk/windows/troubleshooting/common-issues.md`. That file is a quick diagnostic guide for problems with the Zoom Video SDK on Windows, and it covers a symptom checklist, error code tables, and fixes for session, video and audio failures.